Letting tokens from a federation issuer (an external identity provider registered with the organization) authenticate as a user, a service account or an OAuth app is the job of an OIDC federation rule. Creating one adds an entry to the compliance activities that the Claude API lists at `GET /v1/compliance/activities`. The entry isn't a full description of the rule: any extra matching on a condition expression or token claims is left out. Its activity type is `platform_federation_rule_created`.